**Q: I assumed every new Claude Science chat over SSH gets its own separate set of packages. Is that always so?**

Not with Claude desktop app version 19.28495 or later. Starting with that version, new Claude Science chats that run sandboxed code on the same SSH-connected machine share their package environments.

There are two exceptions. Chats don't share environments if the machine uses Slurm, or if it has a network home folder. When SSH chats don't share environments, starting a chat can delete the Python and R packages of inactive chats to free disk space. Your work files are kept, and Claude reinstalls the packages when you go back to such a chat, apart from any that were added with shell commands.